A research assistant in an agronomy lab has received a folder of soil-sensor files. She needs to load them, see what shape the data is in, set checks for faulty readings, and fix a nightly job that a former colleague built and that now fails. The lab works in Oracle AI Data Platform (AIDP) Workbench.

The Oracle AI Data Platform Workbench Engineer Agent, Oracle's plugin for Claude Code, covers each step. It ingests files, which handles the folder. It profiles data and sets quality rules, which handles the inspection and the checks. It authors and repairs pipelines, so it applies to both the broken nightly job and any new one. If she needs a cluster, the plugin provisions clusters, and it debugs via the Spark UI.

She directs this work in natural language from Claude Code, and the plugin runs via the official Oracle `aidp` CLI.